The header value `managed-agents-2026-04-01` identifies the Claude Managed Agents beta. The feature is available, at beta status everywhere, on the Claude API, Amazon Bedrock, Claude Platform on AWS, and Claude Models on Google Cloud (Anthropic managed). Amazon Bedrock carries a caveat: some of how agents are defined works differently there, so behavior seen on another platform may not carry over exactly.